Reclaim.ai lists eight tools for Claude whose names deal with tasks. Three carry the product's name: `create_reclaim_task`, `delete_reclaim_task` and `search_reclaim_tasks`. Two are named for retrieving tasks: `get_at_risk_tasks` and `get_suggested_tasks`. The remaining three are `start_task`, `stop_task` and `log_task`. All of them appear in the tool list on the Reclaim.ai page of the Claude marketplace.